A bike shop's assistant has saved a note with the wrong opening hours. Tomasz, who maintains the shop's Rust backend, wants to read the note, correct it, and remove an outdated duplicate next to it.

The Anthropic Rust SDK handles single entries of a memory store through the beta client `client.beta().memory_stores().memories()`. All three jobs use one path, `/v1/memory_stores/{memory_store_id}/memories/{memory_id}`, and differ in HTTP verb and return type:

- `retrieve(MemoryRetrieveParams)` sends `GET` and returns `BetaManagedAgentsMemory`.
- `update(MemoryUpdateParams)` sends `POST` and also returns `BetaManagedAgentsMemory`.
- `delete(MemoryDeleteParams)` sends `DELETE` and returns `BetaManagedAgentsDeletedMemory`.

```rust
// params: MemoryUpdateParams
client.beta().memory_stores().memories().update(params).await
```

An update travels as `POST`, so Tomasz should look for that verb in his request logs. The result of `delete` has a type of its own and needs separate handling.